**Claude Code 2.1.120, by audience**

**For Windows users.** Git for Windows (Git Bash) is no longer required as of this release. On a machine that lacks it, PowerShell serves as the shell tool for Claude Code.

**For people who maintain CI jobs.** The `/ultrareview` command received a non-interactive form for CI and scripts:

```
claude ultrareview [target]
```

It writes its findings to stdout, or raw output when `--json` is given. An exit status of 0 signals completion, and 1 signals failure.

**For skill authors.** The content of a skill can include `${CLAUDE_EFFORT}` to refer to the effort level currently in use.

**For plugin and marketplace maintainers.** The checks in `claude plugin validate` began to admit additional fields. A `marketplace.json` file may carry `$schema`, `version` and `description` at its top level, and a `plugin.json` file may carry `$schema`.

**For VS Code users.** Two behaviors of the extension changed. Entering `/usage` brings up the native Account & Usage dialog, where previously it returned the session cost as plain text. Voice dictation also started to respect the `language` setting in `~/.claude/settings.json`.